While preparing an access request for a new Zoom app, an IT administrator named Helen asks the developer which permissions it needs. The developer suggests guessing one broad permission from the product's name and moving on.

Guessing does not suit the Zoom Revenue Accelerator API. The permissions involved are called scopes, and the Revenue Accelerator reference in the Zoom plugin, a partner-built Claude plugin in the anthropics/knowledge-work-plugins repository, notes that scope names are defined per operation and are frequently granular. Its advice is to check the Zoom API Hub operation page for the exact scopes before implementation.

So Helen asks for a list of the operations the app will call, such as GET `/zra/conversations` and DELETE `/zra/conversations/{conversationId}`. The developer then opens each operation's page on the Zoom API Hub and copies down its exact scope names before any code is written.